The Vault admin at a print shop handed a developer two strings, a role ID and a secret ID, for the self-hosted Claude Managed Agents server behind the shop's proof-checking agent. The developer isn't sure where each one goes.

They belong to the `approle` login method, available with `secret_store.type: hashicorp_vault`, and the server takes them differently. The ID of the AppRole role is a value in `secret_store.approle.role_id` (`CMA_SECRET_STORE__APPROLE__ROLE_ID`). The role's `secret_id` goes in a file, and `secret_store.approle.secret_id_file` holds that file's path. Both settings are required.

```yaml
secret_store:
  type: hashicorp_vault
  prefix: proofs/
  address: https://vault.example.com
  approle:
    role_id: YOUR_ROLE_ID
    secret_id_file: /etc/cma/approle-secret-id
```

`secret_store.approle.mount_path` defaults to `approle` and needs a value only if Vault mounts the method elsewhere. Exactly one login method is allowed, so `token_file` and `kubernetes` stay unset.